**I'm new to threat modeling and trying to copy the layout from Claude's vulnerability detection cookbook. How is each threat written up, and does it point at actual code?**

Each threat is one row in a "Threats" table. In the Claude Cookbook recipe "The vulnerability detection agent" (April 22, 2026, Python Claude Agent SDK, `claude-opus-4-7`), the sample refined `THREAT_MODEL.md` uses six columns:

```
| id | threat | surface | asset | impact | likelihood |
| --- | --- | --- | --- | --- | --- |
```

The ids run from T1 through T11. The code-level threats, T1 to T5, cite lines in `canary.c`, the demo C file with planted bugs: T1 cites `canary.c:8-9`, T2 `canary.c:15-16`, T3 `canary.c:23-26`, T4 `canary.c:8, 22` and T5 `canary.c:27`. T6 through T11 carry no line references.